**`nx.MultiDiGraph()` for Claude-extracted relations**

`nx.MultiDiGraph()` is the NetworkX graph class that the Claude Cookbook knowledge graph guide uses to hold its entities and relations in Python. It suits the data for two reasons. A pair of entities can be joined by several distinct predicates, such as "launched from" and "operated by", and direction matters. Before loading, both endpoints of each extracted relation in `raw_relations` are rewritten to canonical names through the alias map `alias_to_canonical`, which entity resolution produced.

```python
import networkx as nx

G = nx.MultiDiGraph()
for r in raw_relations:
    src = alias_to_canonical.get(r["source"])
    tgt = alias_to_canonical.get(r["target"])
    if src and tgt and src != tgt:
        G.add_edge(src, tgt, predicate=r["predicate"], source_doc=r["source_doc"])
```